**Step-by-step trace: one PDF form through Anthropic's example Agent Skill**

This trace follows a request to fill out a PDF form through an Agent Skill, a set of instruction files and scripts that Claude consults for a task. Two files matter: the instructions in `pdf/forms.md` and the Python script `pdf/extract_fields.py`.

**Step 1: classify the form.** The instructions open by asking whether the PDF has fillable form fields. They have Claude answer by running this command from the directory that contains `forms.md`:

```bash
python scripts/check_fillable_fields <file.pdf>
```

**Step 2: branch.** The result selects what Claude follows next, either the "Fillable fields" instructions or the "Non-fillable fields" instructions.

**Step 3: extract.** Under "Fillable fields", Claude is told to run a second command from the same directory:

```bash
python ./extract_fields.py <input.pdf> <fields.json>
```

Because the command runs inside `pdf/`, the relative path points to `pdf/extract_fields.py`.

**Step 4: inside the script.** It opens the PDF with `PdfReader` from pypdf and saves the form fields as JSON. Its entry point guards the argument count:

```python
if __name__ == "__main__":
    if len(sys.argv) != 3:
        print(f"Usage: python {sys.argv[0]} <pdf_path> <output_json_path>")
        sys.exit(1)
    write_field_info(sys.argv[1], sys.argv[2])
```

A call with the wrong number of arguments prints the usage line and exits with status 1.

Both commands in this trace are executed, not read. Claude can run a bundled script without bringing its contents into the context window. For most utility scripts, execution is the preferred treatment because it is more reliable and more efficient than having Claude read the code.